**I've got an API key already, so I assumed any key from any Claude organization can pull the per-user usage report. Is that right, and how do I send it?**

Not any key. The legacy Get Per-User Token Usage endpoint, `GET /v1/organizations/analytics/user_usage_report`, has two requirements: the key must carry the `read:analytics` scope, and the organization must be on a Claude Enterprise plan.

With a qualifying key, send it as a bearer token in the `Authorization` header:

```bash
-H "Authorization: Bearer $ANTHROPIC_API_KEY"
```

In a shell, use double quotes around that header so that the `$ANTHROPIC_API_KEY` variable is expanded. For new integrations, the recommended route is `GET /v1/organizations/analytics/usage` in the Usage and Cost Analytics API.